**Question: I just added a repository to Claude Code Review and it's reviewing on each push. I never chose that. Did I click something wrong?**

Probably not. A repository added from the **Add a repository** dialog starts with **Review runs** set to **After every push**, the option that runs the most reviews.

There is one exception. If the repository's GitHub organization is covered as a whole, meaning **Review runs** is set on the organization's row in the **Repositories** table, the new repository takes that row's setting instead.

To run fewer reviews, an Owner or Claude Ship admin clicks **Edit** on the repository's row in **Organization settings > Claude Ship** and selects **Once after PR creation** or **Manual (@claude review)**.